**Matching the hook's parser to what the Agent Proxy forwards**

The goal when parsing in a request hook (`request`) is to read the request the way Claude Code's self-hosted Agent Proxy forwards it. That means treating standard input as bytes, recognizing no line break other than CRLF, and recognizing no separator in the request line other than the ASCII space. A query that fails to parse should get the request blocked. For hooks written in Go, the function whose error triggers that block is `url.ParseQuery`.